The Feature Dev plugin in the Claude marketplace is a structured 7-phase workflow for building features systematically. It does not jump straight into code. The user is guided through understanding the existing codebase, clarifying requirements and designing the architecture thoughtfully, and quality reviews are conducted both before and after implementation.